An IT administrator is asked by a colleague what happens when an assistant summarizes several Slack channels at once, and how far back it reads. She wants to know which calls are made and how many messages each channel contributes.

In the partner-built Slack plugin of the GitHub repository anthropics/knowledge-work-plugins, the channel-digest command lays out two tool calls per channel. First it tells Claude to call `slack_search_channels`, which finds the channel ID from the name the user supplied. Then it tells Claude to call `slack_read_channel` to read that channel's recent messages.

The read uses a limit of 50 messages per channel, and the command gives its reason: "to keep things manageable." She can tell her colleague that the cap applies to each channel separately, so a digest of four channels reads at most 50 messages from each of the four.